**Telling apart Anthropic's role sessions in CloudTrail**

*EFS, customer-owned S3 bucket. CloudTrail shows Anthropic assuming our roles. How do I know what each session was for?*

Read the source identity on the record. When Anthropic assumes one of the IAM roles you created for customer-owned storage with Enterprise Frontier Safeguards (EFS, in beta), AWS CloudTrail writes a record in your account, and that record includes a source identity naming the kind of work being done. The value stays with the session: each call made afterward in the same session has that source identity too. So you can use it both to identify the purpose of the role assumption and to recognize what type of work the later calls belong to.